**Code challenge method for Claude MCP connectors: what should my OAuth metadata list?**

List `S256`. The authorization server metadata behind a Claude MCP connector should advertise this field and value:

```json
"code_challenge_methods_supported": ["S256"]
```

It belongs in the JSON that your authorization server returns from `/.well-known/oauth-authorization-server` or `/.well-known/openid-configuration`; only one of those endpoints is needed, and it should return `200` with valid JSON. While you have that document open, also confirm it includes a `registration_endpoint` (DCR) or advertises `"client_id_metadata_document_supported": true` (CIMD), unless your connector uses pre-registered credentials. All of these belong to the discovery metadata step of the connector diagnostic checklist.